Adopting a beta feature in a working Java batch job for Claude takes four edits, which make a handy checklist. A Message Batch here means a set of Messages API requests processed asynchronously.

1. Client path: replace `client.messages().batches()` with `client.beta().messages().batches()`.
2. Imports: take `BatchCreateParams` and `BatchResultsParams` from `com.anthropic.models.beta.messages.batches`; the class names stay as they were.
3. Result types: `MessageBatch` becomes `BetaMessageBatch`, and `MessageBatchIndividualResponse` becomes `BetaMessageBatchIndividualResponse`.
4. Beta name: call `.addBeta(...)` on the outer `BatchCreateParams` builder, not on `Request.Params`.

```java
BatchCreateParams params = BatchCreateParams.builder()
    .addBeta(betaName) // the string naming the beta
    .addRequest(request)
    .build();
BetaMessageBatch batch = client.beta().messages().batches().create(params);
```